To tell an MCP server which directories or files to work with, the Model Context Protocol specification revision 2026-07-28 suggested three routes. A path can be given as a tool parameter, expressed as a resource URI, or set in the server's configuration. These were offered as the migration away from Roots, a feature that the same revision deprecated. Roots stays fully functional during its deprecation window, although new clients and servers should not adopt it.